**Q: Which Claude models let me choose between a fixed thinking budget and adaptive thinking? I want to compare the two on one model before migrating.**

Three models support both modes, plus effort: Claude Mythos Preview, Claude Opus 4.6, and Claude Sonnet 4.6. Each accepts extended thinking (thinking type `"enabled"` with a fixed `budget_tokens`) as well as adaptive thinking, so any of them works for a same-model comparison on the Claude API. On Claude Opus 4.6 and Claude Sonnet 4.6, extended thinking support is marked deprecated. Treat the fixed-budget side of the test as the baseline you're leaving, since requests that set `budget_tokens` migrate to adaptive thinking and effort.